Priya, a platform engineer, keeps her company's Anthropic organization in Terraform. A colleague has sent her the ID of one access role, and she wants her configuration to read that role's details. The Anthropic Terraform provider, which is in public beta, includes a data source for this, `anthropic_rbac_role`. It looks up a single RBAC Role (RBAC stands for role-based access control), and its only required argument is `rbac_role_id`, a String holding the ID of the role.

```hcl
terraform {
  required_providers {
    anthropic = {
      source = "anthropics/anthropic"
    }
  }
}

variable "role_id" {
  type = string
}

data "anthropic_rbac_role" "selected" {
  rbac_role_id = var.role_id
}
```

Running `terraform init` installs the provider from the Terraform Registry. `anthropics/anthropic` is the only official source address. Because the provider is beta software, later breaking changes may require Priya to update this configuration.